# How to check one draft against a checklist with Claude Tag in Slack

Use these steps when a draft is ready to go out and has to pass the team's checklist first. Claude Tag is addressed by mentioning `@Claude` in a Slack message.

**1. Find out what the channel is connected to.** Post this question in the channel where the review is happening:

```text
@Claude what can you access from this channel?
```

Look for a "Knowledge and docs" connection in the answer. Google Drive, Notion and Confluence are examples. Document review requires one, since Claude reads the draft and the checklist from there. If the channel lacks it, an admin can add the connection.

**2. Put the checklist where Claude can open it.** Keep it as a readable document, stored in the connected tool or linked in the channel. This is better than restating its items in channel memory.

**3. Paste the request.** Name both the document and the checklist:

```text
@Claude review the launch announcement doc against the review checklist, and post one finding per item: met, not met, or unclear, plus the section you based each call on.
```

**4. Follow the thread.** Claude reads the draft and the criteria from the connected tool and posts progress under your message. The findings arrive in that thread as well.

**5. Open the cited sections.** The last clause of the request asks Claude for the section behind each call. That clause makes each finding checkable, because you can open the passage Claude read and compare it with the verdict of met, not met or unclear.